**Office keeps hanging when I use Claude for M365, and IT asked me for details. What do I send them, and where do I get it?**

Send two things: the chat transcript and the time of the problem. To get the transcript, select More options in the Claude pane, then Download Transcript. Pass that file to your IT admin through your usual support channel, along with the time the hang or crash happened. Keep in mind that the downloaded file contains your chat.

This is the step to take when something goes wrong in Claude for M365 or when Office stops responding often. The transcript shows what Claude was doing when the trouble started, and the time lets your admin find the matching records.